Diego, a backend engineer, tried packing everything into one request: "Work out what genre this topic is, then follow whichever of these six instructions applies." He is unhappy with the bloated prompt and wonders how the job is normally divided.

A routing workflow divides it into two separate calls to Claude:

1. **Categorization.** The application sends the user's input with a categorization prompt that asks Claude to classify the content type.
2. **Specialized processing.** Based on Claude's answer, the application picks the specialized prompt for that category and uses it to generate the actual content.

For Diego, this means the first call produces only a category, such as Comedy or Reviews. His server reads that category, selects the matching prompt and makes the second call, which returns the script the user asked for.